**Using a proxy from a Deno weather-alert service**

A weather-alert service written for Deno asks Claude to turn forecast data into short plain-language notices. Its network sends outbound traffic through a proxy listening at `http://localhost:8888`, and the developer can't find where the Anthropic TypeScript SDK accepts that address.

The address goes on a Deno HTTP client, which is then handed to the SDK. The SDK supports Deno v1.28.0 or higher and is imported from `npm:@anthropic-ai/sdk`. First, `Deno.createHttpClient` builds an HTTP client whose `proxy` object holds the `url`. Second, that object is passed as `client` within `fetchOptions`, the option that adds custom settings to the SDK's `fetch` calls:

```typescript
import Anthropic from "npm:@anthropic-ai/sdk";

const httpClient = Deno.createHttpClient({ proxy: { url: "http://localhost:8888" } });
const client = new Anthropic({
  fetchOptions: {
    client: httpClient
  }
});
```

Other runtimes differ: Bun takes a URL string in `proxy`, and Node.js takes an `undici` 7 `ProxyAgent` as `dispatcher`.